**Troubleshooting: the Claude monitoring loop fires when nothing is wrong**

*Applies to:* the control-band loop in Stage 6: Maintain of Claude Academy's AI-native SDLC playbook, where a detection script invokes Claude on a breach.

**Symptom.** The log shows several 1σ crossings a day, and the triage queue holds findings that turn out to be noise.

**Check 1: compare the volume with chance.** The script takes a metric's normal level as the mean of the last 30 days of hourly readings. Each control band ends a set number of standard deviations (σ) above that mean: one for the 1σ band, two for the 2σ band, and so on. With a mean of 0.2 and a σ of 0.02, the 3σ band ends at 0.26. A steady, bell-curved metric read 720 times a month crosses 1σ about four times a day (one reading in six), 2σ about 16 times a month (one in 44) and 3σ about once a month (one in 740). Volumes near those figures are expected. They are the reason that the 1σ tier only logs and that even the 3σ tier holds Claude to gated routes.

**Check 2: look at the metric.** The service owner or platform engineer should start with one metric that has a stable rolling baseline, such as PR cycle time, CI test failure rate or post-deploy 5xx rate.

**Check 3: confirm that triage is happening.** The service owner or on-call engineer chooses fix now, schedule or dismiss for each finding and sends product-facing ones to the product owner. Dismissals tune the bands and help cut the noise.

**If the finding was real.** After the fix ships, add an eval for the incident to protect against such issues in future.